**If I drop effort to `low` on Claude Sonnet 5.6, will it accept `{"type": "disabled"}` for thinking?**

It won't. On Claude Sonnet 5.6, Claude Opus 5.6 and Claude Opus 5.5, thinking is always on, and the Claude API answers `thinking={"type": "disabled"}` with a 400 at every effort level, `low` included. Sending a thinking budget gets a 400 too.

Two request forms are valid on these models, and they are equivalent: leave `thinking` out, or send `{"type": "adaptive"}`. The control you do have is thinking depth, set through `output_config.effort`. In Python:

```python
response = client.messages.create(
    model="claude-opus-5-6",
    max_tokens=16000,
    output_config={"effort": "low"},
    messages=[{"role": "user", "content": "What is 27 * 453?"}]
)
```

That call still runs with thinking on, even though it has no `thinking` parameter.